**How many tunnels does one breached machine affect?**

Count the MCP tunnels that have an install on the machine or cluster where you suspect an intruder, because each of them needs its own run through the procedure. If installs of tunnels A and B sit on a suspect host, both are covered. Suspicion alone is enough, and the same holds for an intruder suspected in an Owner's session or account. In Claude Enterprise, these cases all lead to the compromise response.